On-demand compaction is non-blocking from the conversation's point of view. In this Claude API beta (`compact-2026-09-04`), a separate request asks the server to summarize earlier messages into a signed `compaction` block. Until that block comes back, ordinary turns continue, and each one is sent with the full, uncompacted history. One restriction applies throughout the wait: content that has already been sent stays untouched. New messages can be appended, but earlier ones must not be edited.